Diego manages release notes for a mobile app, and his team marks each entry with a small pictograph. When he asks Claude Code to draft entries, he opens a separate character picker, hunts for the symbol, and pastes it into his prompt.

Emoji shortcodes let him stay on the keyboard. In the Claude Code prompt, typing a full shortcode in the form `:name:`, with a colon on each side of the emoji's name, inserts that emoji.

If Diego doesn't remember the whole name, he types `:` followed by two or more characters, and Claude Code shows emoji suggestions. One character after the colon is below that threshold, so he types at least two to see them. He uses the complete `:name:` form for symbols he knows well and the suggestions for the rest.